# Worked example: editing a Claude Code prompt with vim motions

Suppose vim editor mode is on in Claude Code, you are in NORMAL mode, and the prompt holds this line:

```text
rename load(cfg, env) to load(cfg)
```

**Reach the arguments.** Press `0` to go to the beginning of the line, then `f(` to jump to the first opening parenthesis. Pressing `;` repeats that motion and lands on the second `(`, and `,` repeats it in reverse, returning to the first.

**Stop short of a character.** From the first `(`, `t,` moves to just before the comma, onto the `g` of `cfg`. From inside `env`, `T(` moves to just after the previous `(`, onto the `c`, whereas `F(` lands on the parenthesis itself. All four of `f`, `F`, `t` and `T` search the current line.

**Match a bracket.** With the cursor on the first `(`, `%` jumps to the `)` after `env`. From the start of the line, where the cursor is not on a bracket, `%` begins from the next bracket on that line and arrives at the same `)`. It handles `()`, `[]` and `{}`, and it needs Claude Code v2.1.301 or later.

**Move more coarsely.** `w`, `e` and `b` go to the next word, the end of the word and the previous word. `$` reaches the line's end and `^` its first non-blank character.

**Add text.** `A` starts inserting at the end of the line and `I` at its beginning, while `i` and `a` insert before and after the cursor. To add a second instruction underneath, `o` opens a line below, and `O` opens one above.